"Setup token" is the last of the three certificate options for a Claude Enterprise MCP tunnel, used when neither your own server certificate nor your own CA fits. The tunnel stack's setup component creates the certificate authority (CA) and the server certificate for the proxy, `mcp-proxy`. It then adds the CA using an Owner's setup token through the tunnel certificate API, which is in beta. The trade-off is that the CA key is in the deployment.